A cloud engineer's company uses Claude Platform on AWS. She copied a colleague's command for checking a trace export, but it targets `api.anthropic.com` with a bearer API key, while her shell holds AWS credentials.

On Claude Platform on AWS, the beta endpoint Retrieve a Telemetry Destination uses a regional AWS host and a request signed with SigV4, the AWS signing scheme. The call reads the configuration, state, and latest delivery results of a destination, which is an OTLP/HTTP endpoint receiving OpenTelemetry spans.

```bash
curl https://aws-external-anthropic.$AWS_REGION.api.aws/v1/organizations/telemetry_destinations/$DESTINATION_ID \
    -H 'anthropic-version: 2026-10-21' \
    --aws-sigv4 "aws:amz:$AWS_REGION:aws-external-anthropic" \
    --user "$AWS_ACCESS_KEY_ID:$AWS_SECRET_ACCESS_KEY" \
    -H "x-amz-security-token: $AWS_SESSION_TOKEN" \
    -H "anthropic-workspace-id: $ANTHROPIC_AWS_WORKSPACE_ID"
```

The region appears in both the hostname and the `--aws-sigv4` string. The access key and secret go in `--user`, while the session token and workspace ID travel as headers. `DESTINATION_ID` is the `tdst_...` value.